**Q: How can commits survive when a Claude Code self-hosted session is released and later resumed?**

Set `--push-outcome-on-release` on every runner in the environment. A runner with the flag makes a best-effort push of the session's outcome branches before releasing it, and the resumed session starts from those commits. A runner without the flag resumes the session from its starting branch, which is why all runners need it.

Before enabling it, restrict who can push to `claude/*` refs on the source remote. On resume, the runner fetches the previously pushed branch without verifying who pushed it. Behind a self-hosted Agent Proxy, review the Git and GitHub limits for that setup first. Uncommitted changes are still lost. Self-hosted environments are in public beta on Team and Enterprise plans.